**Q: Our aggregator computes the newest version of each MCP server by semver alone and ignores the registry's "latest" flag, since the highest number has to be the newest. Is that fine?**

That approach departs from the recommendation. When an MCP Registry aggregator compares two versions of a server and one carries the "latest" mark, it SHOULD treat the marked version as the later one. The mark isn't redundant with semantic version (semver) order. At publish time the registry tries to parse the version string, and if parsing fails, it always marks that version "latest". A server that has been using semantic versions and then publishes a non-conforming string gets the mark on that new version, even if it would otherwise sort earlier. The registry is still in preview.